**Content errors for turn-scoped system messages**

A turn-scoped system message (`clear_at: "next_user_message"`, in beta on the Claude Messages API) has three validation errors for unsupported content:

```text
messages.3: a turn-scoped system message supports text blocks only (clear_at: 'next_user_message')
messages.3: output_config is not permitted on a turn-scoped system message (clear_at: 'next_user_message')
messages.3.content.0: cache_control is not permitted on a turn-scoped system message (clear_at: 'next_user_message')
```

The first covers non-text blocks such as `tool_addition` and `tool_removal`. The second covers `output_config` on the message, and the third a `cache_control` breakpoint on one of its blocks.